**My connection to the Claude Code session socket drops during a slow command**

*So I wrote a little script that opens the inbox socket, runs my test suite for a couple of minutes, then writes the result. By then the connection's dead. Bug?*

That's intended behavior. Claude Code gives a connection to a session's inbox socket, the local endpoint for cross-session messages, 30 seconds to send a complete line. A connection that hasn't done so in that time is closed.

Reverse the order in your script. Run the slow command first and capture its output, then open the connection and send the message once it's ready. The same applies to anything else that takes a while to produce its text: don't connect until you have something to post.